Each of the three audited Claude Files API requests maps to one label in the Compliance API's Activity Feed. When a file arrives through `POST /v1/files`, look for `platform_file_uploaded`. When someone fetches content with `GET /v1/files/{file_id}/content`, the entry reads `platform_file_content_downloaded`. When `DELETE /v1/files/{file_id}` removes a file, the feed shows `platform_file_deleted`. None of these labels is written unless the organization has the Compliance API turned on at the time. The coverage applies to the Claude Console, CLI sign-ins and Developer API keys.